**Q: I've been reviewing the signed ceilings in the openshell-policy reference in claude-quickstarts. If someone restores last month's ceiling along with its old signature, it looks to me like verification still passes. Am I reading that right?**

You are. A ceiling is the signed file stating the most network access a kind of agent may ever hold, and its signature carries no serial or date. An older signed ceiling, put back in place together with its signature, still verifies. The quickstart's `ARCHITECTURE.md` lists this ceiling rollback as an open point and gives two remedies. One is to keep `policy/` somewhere the agentpolicy account cannot write ceilings. The other is to add a serial that verifiers compare with the ledger, the quickstart's audit log.